Kwame set every lock available for Claude Code, then learned that an app launching it was still deciding which Anthropic organization sessions were pinned to. His own policy never named an organization.

The key is `forceLoginOrgUUID`, one of the settings the five `allowManaged*Only` locks don't cover. With `parentSettingsBehavior: "merge"` deployed, a host app can pass parent settings when it starts Claude Code, and Claude Code honors a parent-supplied `forceLoginOrgUUID` when the managed settings it applies don't set an org UUID.

If Kwame's fleet pins an organization, he sets the org UUID in the managed settings that Claude Code applies. That value blocks the parent's and is the one Claude Code enforces. Claude apps gateway sign-in doesn't check this key. He keeps it out of the gateway's `managed` block, because some signed-in sessions exit at startup when it is there.